A session that is waiting for a tool call to be answered, whether by your client or by a worker, keeps its `/workspace` volume for as long as the wait lasts. This rule applies to self-hosted Claude Managed Agents on Docker Compose. The removal of an idle session's volume 7 days after its last turn covers only sessions with no tool call waiting.